An account manager at a small agency has a Monday meeting where the client expects a written rundown of a rival fitness brand's advertising, in a file that can be passed around. Collecting that by hand would take up her weekend.

The AdWhispr Ads plugin for Claude generates a full competitive brief on any brand, and the brief comes with a downloadable PDF. It covers five things: the longevity curve, the top hooks, the longest-running winners, the format mix, and a positioning verdict. Among the plugin's tools is one named `generate_brief`. With AdWhispr Ads added to Claude, the account manager could ask for a brief on the fitness brand, read through those five parts, and download the PDF to bring to the meeting.